An unopened document is handled as a requirement that has not yet been satisfied, and not as a reduced mode to be patched over with a workaround. When a skill in Claude for Manufacturing needs a Fusion design and the user has not opened it, Claude is directed to report that fact and halt. The rule comes from the plugin's CAD adapter, the `cad-adapter.md` file that defines how skills work with the CAD backend.